**Is there a cap on memory stores in Claude Managed Agents? I'd like one store per project, and some sessions touch a dozen projects.**

Yes, the maximum is 8 memory stores per session, so a dozen won't fit in one. A memory store is a session resource with `type: "memory_store"`, and it provides persistent memory that lasts across sessions. It's attached in the same way as other resources such as files and GitHub repositories.

With twelve projects, you'd either attach only the 8 or fewer stores that a given session needs or split the work over more than one session. Note also that memory stores behave differently in a self-hosted sandbox (`config: {type: "self_hosted"}`) than in a cloud environment.